Merging tool lists from several modules into one Claude API request can create collisions with client toolsets. Before sending, check for two things that cause an `invalid_request_error`: a repeated entry of the same toolset, and a separate tool that carries the toolset's own name. Having computer use next to browser use is permitted. The conflicting pairs are a tool called `browser` with `browser_toolset_20260801` and a tool called `computer` with `computer_toolset_20260801`.